**Anatomy of one request to Claude Platform on AWS**

Following a single call from code to server shows where each setting of Claude Platform on AWS ends up. The service is Anthropic-operated access to the Claude Developer Platform through AWS infrastructure. This Python call, which reads its region and workspace ID from the environment, serves as the specimen:

```python
from anthropic import AnthropicAWS

client = AnthropicAWS()
client.messages.create(
    model="claude-opus-5-6",
    max_tokens=1024,
    messages=[{"role": "user", "content": "Hello"}],
)
```

*The address.* Endpoints follow the pattern `https://aws-external-anthropic.{region}.api.aws/v1/...`. The `{region}` slot sits inside the hostname, so the AWS region given to the client is part of the name of the host that receives the request.

*The signature.* SigV4 is the AWS request-signing scheme, and a SigV4 signature on this platform uses the service name `aws-external-anthropic`. The string is easy to recall because the hostname opens with the same characters.

*The workspace.* A workspace ID routes the request to your Claude workspace. The client above picks it up from `ANTHROPIC_AWS_WORKSPACE_ID`, and a constructor argument is the alternative. One of the two has to supply it, since the value is required and no default exists.

*The model.* The `model` field carries the bare first-party string, here `claude-opus-5-6`. An `anthropic.` prefix belongs to Amazon Bedrock, a separate service that AWS runs, and it is never added on Claude Platform on AWS. Although the hostname contains `aws`, the model ID reads exactly as it would in a call made through the first-party `Anthropic()` client.